Code artifacts sit outside the `artifacts` arrays that Get chat messages returns in the Claude Compliance API for Claude Enterprise organizations. An artifact that Claude creates in a chat can be of this kind, recognizable by the ID prefix `cart_`. The List code artifacts endpoint returns them. That listing has a limit: it does not say which chat each code artifact came from.